**Where should the cleaned-up version of my upload be saved?**

*My task for a Claude Managed Agents session is "fix the date formats in this CSV." I expected the fix to overwrite the file I attached.*

Overwriting isn't possible, because uploaded files are mounted into a session read-only. The agent can read the file under `/mnt/session/uploads/`, and it writes any modified version to a new path.

Phrase the task with a destination. If you want to download the result, `/mnt/session/outputs/` is the useful choice, since the Files API captures what is written there: "Read `/mnt/session/uploads/data.csv`, fix the dates, and save the result as `/mnt/session/outputs/data_fixed.csv`." The agent needs the `write` or `bash` tool for that. A self-hosted sandbox lacks that outputs directory, so name your own in the system prompt.